Store Manager for Horoshop by MakeBox, a plugin in the Claude marketplace for running a Horoshop (Хорошоп) online store from chat, lists several skills among its contents. They include check-catalog, check-payments, connect-horoshop, control-stock, import-price-list and manage-catalog. Each skill handles one kind of job, from auditing the catalog and matching payments to checking the store connection, watching stock, importing supplier prices and editing products.